**Approving a new sender for a Telegram bot**

Letting a person reach Claude Code through a Telegram bot under the `pairing` policy takes an action in each application. In Telegram, the person DMs the bot, which answers with a pairing code. In Claude Code, the user supplies that code to grant approval, once for each person being added. The same flow covers the user's own account on a first setup. In the Telegram plugin from Anthropic's claude-plugins-official repository, the approving command is `/telegram:access pair <code>`.